No Anthropic API key appears among the things to gather before calling Claude through the Anthropic managed service on Google Cloud. Access runs on Google credentials instead: the calling identity holds `roles/claude.user` on the project, and the SDK client takes its Google access token from Application Default Credentials. API keys are simply not part of Claude Models on Google Cloud (Anthropic managed), even though Anthropic operates the Claude API behind it.